A smart-home app reports thermostat readings back to an agent that asked for them. When the home's Wi-Fi drops, the app resends the reading in case the first attempt was lost, then shows a spinner until the agent goes quiet. Lately the spinner sometimes never stops.

The app is answering a tool call twice and then waiting for the `session.status_idle` event. Self-hosted Claude Managed Agents 0.20.0 changed what follows a repeated answer. If a client sends a result for a call that is already closed, or approves or denies such a call, it might receive no idle event at all.

In this case the first reading arrived and closed the call, so the retry was a repeat. The client must not block on `session.status_idle` after answering a call that's already closed.